**Question:** We're putting `ant` commands into a container that runs nightly with nobody watching. My plan was `ant auth login --no-browser`, since there's no browser in there. Is that the headless option for the Claude API?

**Answer:** No, `--no-browser` is still an interactive sign-in. It prints the authorize URL, and a person has to paste the returned code back into the terminal. It suits a remote host that you're logged in to yourself. Interactive sign-in as a whole is intended for local development and scripting on your own machine.

For an unattended job, use Workload Identity Federation, which provides non-interactive authentication for the `ant` CLI in CI, servers, and containers. To check which credential source the workload picked, federation included, run:

```bash
ant auth status
```

It reports status rather than performing a health check, so don't script against its exit status.